An online furniture shop handles returns by comparing a customer's snapshot with the catalog picture. The snapshot is a PNG on disk, while the catalog picture sits on the shop's website. The developer assumed that this meant two separate requests to Claude, or fetching the catalog image first.

One user message is enough in the Anthropic C# SDK. An image on the web is sent by address with `UrlImageSource`, whose `Url` property holds the link. It can share a `List<ContentBlockParam>` with a base64 image and a `TextBlockParam` carrying the question:

```csharp
string imageData = Convert.ToBase64String(File.ReadAllBytes("snapshot.png"));

var message = new UserMessageParam
{
    Content = new List<ContentBlockParam>
    {
        new ImageBlockParam { Source = new Base64ImageSource { Data = imageData, MediaType = MediaType.ImagePng } },
        new ImageBlockParam { Source = new UrlImageSource { Url = "https://example.com/sofa.jpg" } },
        new TextBlockParam { Text = "Do these images show the same sofa?" },
    },
};
```

Both pictures and the question reach Claude together in a single turn.